**My wrapper library drops empty query params. Which organization's plugins come back when `organization_id` never gets sent?**

The ones in the organization where the key was created. That is the default for every `GET` endpoint of the Claude Enterprise Plugins API: with no `organization_id` query parameter, the key reads its own organization. For a `read:plugins` key this changes nothing, since such a key can read only that organization anyway.

Two cases need care. A `read:org_audit` or `read:compliance_org_data` key that reads linked organizations will return its home organization's data when the parameter is dropped, instead of the sibling you meant. A key with no organization of its own has no default to fall back on and must pass `organization_id` on every request. Make the wrapper require the value for such keys.